Mei's company has two kinds of customers. Individuals use its writing assistant directly, and a handful of agencies buy Claude access that her company resells to them. She is registering both with the Claude API and needs to mark which is which.

The beta Create User Profile endpoint (`POST /v1/user_profiles`) takes an optional `access_type` body parameter describing how the platform uses the API for that entity. `application` is the default and means the profile represents an individual end-user of the platform's product. `passthrough` identifies a company the platform resells Claude access to.

For an agency, Mei sends:

```json
{ "access_type": "passthrough" }
```

For individual writers she can omit the field. The returned profile carries an `access_type` field too, except under the legacy `user-profiles-2026-03-24` beta header, where it is absent.